Nobody on a kitchen-appliance maker's platform team recognizes one of the certificates listed for the MCP tunnel in Claude Enterprise behind its warranty assistant. They printed each install's certificate authority (CA) fingerprint after revoking the setup token, and one entry under **Certificates** on the tunnel's page has no match.

Work with an Owner and follow the procedure for revoking an unused certificate. It starts by ruling out a benign explanation: an old CA that an install still serves.

If the CA is still unexplained after that check, revoking it isn't the end of the job. Follow the response to a compromised MCP tunnel as well, even when the Owner has already revoked the CA. A setup token's holder can add a CA until the token is revoked or expires, and revoking the token doesn't remove what it added.